A setup script that installs Anthropic's `ant` CLI through Go can be rerun and never pick up version 2.0.0, the release that brings Claude API version `2026-10-21`. Nothing fails and nothing warns; the script just keeps fetching the latest v1. Homebrew and the release downloads need no change. For Go, the fix is a `/v2` segment in the install path:

```bash
# Stays on the latest v1 release
go install 'github.com/anthropics/anthropic-cli/cmd/ant@latest'

# Path for version 2.0.0
go install 'github.com/anthropics/anthropic-cli/v2/cmd/ant@latest'
```